**Word files counted as "other"**

A business intelligence developer charts attachment types for Claude for Outlook at a Claude Enterprise organization. The purchasing team says it attaches Word and Excel files, yet many uploads land outside the documents bar.

Claude for M365 sorts attachments by MIME type on `agent.query`, the root span of each turn sent to a custom OpenTelemetry collector. `file.upload.document_count` includes `application/pdf`, `application/json`, `application/xml`, any `text/*` type, and any MIME type that contains `document`, `spreadsheet`, or `presentation`, such as those of .docx, .xlsx, and .pptx files. Types such as `application/msword` and `application/vnd.ms-excel` match none of those rules and count under `file.upload.other_count`, while `image/*` files go to `file.upload.image_count`.

Her chart should note that the "other" figure can include Word and Excel files sent with those two types.